**Organization-shared environments for a standard domain list**

An organization-shared environment is how an Owner gives a team one standard allowed-domains list for Claude Code cloud sessions. The Owner creates it with **Limited** network access and enters the list. This is needed because, outside the unified HIPAA configuration, every cloud environment keeps its own list and no server-managed setting adds domains to it. To stop members from using their own lists, an Owner can turn off personal environments, which requires a Team or Enterprise plan.